An engineering lead at a freight logistics company is comparing two setups for its route-summary tool. One keeps data in storage that Anthropic manages, with no Anthropic staff reviewing safety findings. The other keeps it in the company's own storage, with employees doing the reviewing.

Claude Platform has a program for each. Enterprise Data Controls, which is in beta on Claude Platform, lets the organization turn off Anthropic Human Review on Anthropic-managed storage. Anthropic Human Review is the review of automated safety monitoring findings by a small team at Anthropic. Enterprise Frontier Safeguards (EFS) matches the second setup: the organization brings its own storage and does its own review.

The lead doesn't have to seek access to each one separately. An eligible enterprise organization on Claude Platform gets both by accepting the terms from the Programs page in the Claude Console, at `https://platform.claude.com/settings/programs`.